A book club runs its discussions through a member's homemade Windows meeting app. The organizer wants a button that ends the automatic recap once the talk drifts to weekend plans, and the member who codes wonders who should see that button.

The answer arrives with `onSmartSummaryStateStarted`, the callback in the Zoom Meeting SDK for Windows that signals Zoom's Smart Summary is active. It passes an `IMeetingStopSmartSummaryHandler*`, and that handler's `StopSmartSummary()` stops the summary. The pointer is `nullptr` if the current user can't stop it, so a null check both guards the call and tells the app whether a stop button makes sense for this user. The Zoom plugin in Anthropic's knowledge-work-plugins repository shows the pattern, with the stop call left commented out until needed:

```cpp
void onSmartSummaryStateStarted(
    IMeetingStopSmartSummaryHandler* handler) override 
{
    // handler is nullptr if current user can't stop it
    if (handler) {
        // Can stop if needed
        // handler->StopSmartSummary();
    }
}
```